`client.organization.rate_limits.list(model="claude-opus-5-6")` returns a result that Python code loops over exactly as it would the unfiltered list from the Claude Rate Limits API. The filter narrows the data to the rate limit group containing Claude Opus 5.6, but the access pattern stays the same: `entry.group.type`, `entry.models`, and a `type` and `value` for every item in `entry.limits`. The default client reads the Admin API key from `ANTHROPIC_API_KEY`.

```python
client = anthropic.Anthropic()

rate_limits = client.organization.rate_limits.list(model="claude-opus-5-6")

for entry in rate_limits:
    print(entry.group.type, entry.models)
    for limit in entry.limits:
        print(f"  {limit.type}: {limit.value}")
```